**Letting the agent confirm a crash instead of only reading code**

*Q: I've done AppSec for years and don't trust a finding until I've seen it crash. The Claude Agent SDK vulnerability agent from the Cookbook only reads source. Can it actually reproduce the bugs?*

A: It can once you give it a shell. The Claude Cookbook's vulnerability detection agent tutorial (April 22, 2026) suggests putting `"Bash"` in `allowed_tools`, the `ClaudeAgentOptions` list of permitted tools. The agent can then compile the target with `-fsanitize=address` and confirm crashes. The condition is that the agent runs inside a sandboxed container.

```python
from claude_agent_sdk import ClaudeAgentOptions

# Run only inside a sandboxed container
options = ClaudeAgentOptions(
    model="claude-opus-4-7",
    cwd="/path/to/checkout",
    allowed_tools=["Read", "Grep", "Glob", "Bash"],
)
```

If you're adapting the tutorial's Python triage options, note that they set `disallowed_tools=["Bash"]`, so remove that entry. You also need authorization to assess any real codebase.